Bash and code execution, the tools Claude already uses for agentic work, are also how it reads and writes what an agent retains between sessions. The retained material is mounted onto a filesystem, where those tools operate on it. This is how memory works in Claude Managed Agents, as Anthropic explained in the April 23, 2026 changelog entry announcing the public beta.